After the reviewer agent has been created and its ID returned, the next step in Claude Managed Agents (beta `managed-agents-2026-04-01`) is to start a session for it. The request identifies the agent with `"agent": {"type": "agent", "id": "agent_abc123", "version": 1}` and the environment with `"environment_id": "env_abc123"`. It also includes `"async_tools": {"type": "enabled"}` and `"title": "Code review session"`. A `github_repository` object in `resources` mounts the code under review. All of these go in one JSON body to `POST /v1/sessions`, and the order matters: a session needs an agent that already exists.